**CI job has no TTY. How should it message a Managed Agents session and follow the reply?**

*`ant beta:sessions connect` is what I use by hand, so I reached for it first.*

That command is meant for people. It needs an interactive terminal, and `--web`, which serves a browser viewer, is the only exception. For scripts, the `ant` CLI provides `ant beta:sessions:events stream` to receive events and `ant beta:sessions:events send` to post them:

```sh
ant beta:sessions:events send --session-id "$SID" \
  --event '{type: user.message, content: [{type: text, text: "Summarize X"}]}'
```

Open the stream before sending, since it delivers only events emitted after it opens. If the job grows into application code that reacts to tool-use events or reconnects after drops, move it to the SDK.